When Instacart or Booking.com turns up in a Claude conversation without being requested, a person might suspect an ad. It isn't one. The app appeared because the person had connected it and it fit the request. Claude's suggestions of connected apps carry no advertising, and sponsored rankings and paid placements don't exist among them, since Claude takes no money for recommending any of these apps.